# Troubleshooting: enabling a federation rule for a workspace (Claude API)

These entries cover `POST /v1/organizations/federation_rules/{federation_rule_id}/workspaces`, the Add Federation Rule Workspace endpoint, which enables a workload identity federation rule for a workspace.

**The request used an Admin API key and was not accepted.** This endpoint refuses Admin API keys. Authenticate instead with an OAuth access token that has the `org:admin` scope, from `ant auth login --scope org:admin` or from a workload identity federation rule.

**The response has HTTP status 400.** Check whether the rule has been archived. Archived federation rules are rejected with 400.

**The response has HTTP status 403.** Read `error.details.error_code` in the response body. The code specific to this endpoint is `sandbox_egress_restricted`, returned with 403. The general HTTP errors that any Claude API method can return also apply, so the error code tells you which case you have.

**An `org:admin` token cannot manage a certain rule.** Look at the rule's `oauth_scope`. OAuth tokens can manage rules scoped `workspace:developer` or `workspace:inference`. A rule with some other scope may need a Console session.

**Enablement succeeded, but token exchange into the workspace is rejected.** The enable call does not verify that the rule's target service account belongs to the workspace, so a successful response says nothing about membership. Token exchange does enforce it and fails unless the target is a member. Make the service account a member of that workspace. The default workspace is the exception, because the target is implicitly a member of it.